**Images and PDF citations in the Claude API**

PDF citations, part of the Claude API citations feature, have a limit concerning images. The images inside a PDF are processed, yet only text content can be cited at this time. A citation returned for a PDF therefore points to the document's text, identified by page numbers, and not to a picture. The citations feature runs on all current Claude models, including `claude-sonnet-5-5`, the model used in the Claude Cookbook's Citations notebook.